What happens to a Slack channel's stored settings when a script repeats setup and the Claude Tag API refuses it? They stay as they were, apart from the reply mode exception that follows a `409`. The script should also expect update errors in this case. In this beta API for Claude Enterprise organizations only, a channel that is already set up makes the Set Up Slack Channel request work like an update.